**Q: I'm new to this and a bit lost. Sometimes I have only a rough idea for a questionnaire, and other times I've already got one in Jotform that needs reworking. Which part of the Survey Builder plugin for Claude handles each case?**

The split depends on whether the survey exists yet. In Jotform's Survey Builder plugin for Claude, `create-survey` takes an idea and creates a new styled survey from it, so it fits the rough-idea case. For a survey that is already there, use `edit-survey`, which changes the questions, their order or the design. Rewording a question, moving questions around or adjusting the look of an existing survey all fall to `edit-survey`.